The `worker-classification` skill, part of the employment-legal plugin in Anthropic's claude-for-legal GitHub repository, contains what it calls a consequential-action gate. The gate applies before the skill produces a final "Proceed as IC / employee / agency / vendor" recommendation, where IC means independent contractor. At that point the skill instructs Claude to read the `## Who's using this` heading in the plugin's configuration file and check whether the user's Role is Non-lawyer. The file sits at this path:

```
~/.claude/plugins/config/claude-for-legal/employment-legal/CLAUDE.md
```